**Why a skills listing stops at 20 results, and how to change it**

A plain request to `GET /v1/skills`, the beta List Skills endpoint of the Claude API, uses a page size of 20. To get larger or smaller pages, set the optional `limit` query parameter to any value from `1` through `1000`. Since 1000 is the ceiling, a list longer than that spans more than one page. This request uses the largest page size allowed:

```bash
curl "https://api.anthropic.com/v1/skills?limit=1000" \
    -H 'anthropic-version: 2026-10-21' \
    -H "Authorization: Bearer $ANTHROPIC_API_KEY"
```